**Q:** Tried `inference_geo=us` as a filter on the Claude organization usage report. What's the right spelling, and which values exist?

**A:** The filter is plural with brackets, `inference_geos[]`, and its valid values are `global`, `us` and `not_available`. The singular `inference_geo` is the dimension name, used in `group_by[]=inference_geo`. Either form tracks your data residency controls and helps verify geographic routing across the organization. Here is US usage by model:

```bash
curl "https://api.anthropic.com/v1/organizations/usage_report/messages?\
starting_at=2026-02-01T00:00:00Z&\
ending_at=2026-02-08T00:00:00Z&\
inference_geos[]=us&\
group_by[]=model&\
bucket_width=1d" \
  -H "anthropic-version: 2026-10-21" \
  -H "x-api-key: $ANTHROPIC_ADMIN_KEY"
```

Models released before February 2026 report `not_available`. The endpoint is in the legacy Usage and Cost API for Claude Console organizations; use the beta Usage and Cost Analytics API for new integrations.